**Is it safe to retry a failed chat delete, or is the chat now half gone?**

*Asked by an experienced backend engineer:* My rule is never to retry a destructive call after a 5xx, since the resource may be partly removed. My Claude API call to `DELETE /v1/compliance/apps/chats/{claude_chat_id}` returned 503 with `chat_delete_remote_sessions_unconfirmed`. I assume I should not resend it?

**Answer:** For this particular error, you can retry. The Delete chat compliance endpoint returns that 503 when it cannot confirm the deletion of the chat's remote sessions, which it deletes first, and it leaves the chat unchanged when that happens. Resend the same request with the same `claude_chat_id`. Check for the `chat_delete_remote_sessions_unconfirmed` code, since the retry guidance is tied to it, and remember that a retry that succeeds deletes the chat irreversibly.